**Q: How do I get my own deal information into the Claude Sales plugin? We have a call recording tool and a few data tools, but some of my stuff is just notes and spreadsheets.**

There are two routes. One is to connect your systems via MCP, the connection method that the Sales plugin's Claude marketplace listing names. The systems it lists are your CRM (customer relationship management system), call transcription platform, enrichment tools and chat, and connecting them gives the plugin richer context. The other route is to work standalone. In that mode you paste notes, upload CSVs and describe your situation, which suits the notes and spreadsheet data you mention.